**`allowed_inference_geos` and sessions already in progress**

`allowed_inference_geos`, the workspace allowlist of inference geographies, governs running Claude Managed Agents sessions as well as new ones. A session's `inference_geo` pin, set in the `model` object to fix the geography serving model requests, is rechecked against the list on every turn. When the list narrows and the pinned value is no longer on it, the running session refuses further turns, and new sessions can't be created from that agent either.